**Returning tool output to Claude and deciding when to stop**

After Claude requests tools in a Messages API response, the application records the reply as an assistant message, runs every block whose `type` is `"tool_use"`, and answers with a single user message. Each answer links to its request through `tool_use_id` in a `tool_result` block. The August 9, 2026 Claude Cookbook cost optimization guide repeats this for up to 6 turns by default (`max_turns`), stopping sooner if Claude calls no tools or calls a terminal decision tool such as `approve_claim`. This cycle is the tool-use agent loop. In the Python below, `execute_tool` is application code.

```python
messages.append({"role": "assistant", "content": r.content})
calls = [b for b in r.content if b.type == "tool_use"]
messages.append({"role": "user", "content": [
    {"type": "tool_result", "tool_use_id": tu.id, "content": execute_tool(tu.name, tu.input)}
    for tu in calls
]})
```